# Audit worksheet: inspecting the configuration behind an EFS workspace

Use this worksheet for a periodic look at how a platform that offers Enterprise Frontier Safeguards (EFS) to customers on Claude Platform has wired things up. It inspects configuration, not responses, because a Messages API request sent through the wrong workspace can succeed without EFS.

**Item A: provisioning code.** Find the code that turns on EFS for existing workspaces through the Admin API.

- Pass: a single request attaches the bucket and turns off Human Review.
- Pass: that request gives one bucket to both `safeguards_storage` and `transcripts_storage`. Java and PHP code spells them `safeguardsStorage` and `transcriptsStorage`. C# and Go code spells them `SafeguardsStorage` and `TranscriptsStorage`.
- Finding: the work is split over two requests, or the fields name different buckets.

**Item B: credentials that span workspaces.** List each service whose credential is valid for more than one workspace.

- Pass: its Messages API requests choose the EFS workspace with the `anthropic-workspace-id` header.

**Item C: single-workspace keys.** For each Developer API key for one workspace, look at the key's scope, which is what sets the workspace.

- Pass: the scope is the EFS workspace.

**Item D: engineers' machines.** CLI sign-in is the credential for onboarding calls (user profile and eligibility list calls) on a person's own machine, and engineers may also send Messages API requests with it. Ask one to demonstrate the routine for those requests: sign in under a CLI profile for the EFS workspace, then run these commands.

```bash
ant profile activate <profile>
ant auth status
```

- Pass: the engineer activates the profile for the intended workspace and confirms it with the status command before sending requests.